**Where exactly can an asterisk go in a domain filter entry?** New to Claude's web tools and trying not to guess.

Only in the path, after the domain. For `allowed_domains` and `blocked_domains` on Claude API server tools, `example.com/*` and `example.com/*/articles` are valid. A wildcard inside the domain name is not, which rules out `*.example.com` and `ex*.com`. The API checks the format at request time and rejects an invalid entry with a 400 `invalid_request_error`.

You don't need a wildcard to reach subdomains, because plain `example.com` already includes `docs.example.com`. Path entries also help only with web search: web fetch matches on the domain alone, so an entry containing a path never matches a URL it fetches.